**Q: I'd like to see the most recently changed review cases at the top, not the most recently sent ones. Can the Claude API sort that way?**

It can. The beta List Review Cases endpoint (`GET /v1/compliance/review/cases`) has two sort parameters. `order_by` picks the field: `created_at`, the default, is when Anthropic sent the case, and `updated_at` is when the case last changed. `order` picks the direction: `desc`, the default, puts the newest first, and `asc` puts the oldest first. Results are sorted by the `order_by` field and then by the case `id`.

Because `desc` is already the default, you only need to change the field:

```bash
curl "https://api.anthropic.com/v1/compliance/review/cases?order_by=updated_at" \
    -H 'anthropic-version: 2026-10-21' \
    -H "Authorization: Bearer $ANTHROPIC_API_KEY"
```